A developer at a tutoring company wants his backend to produce a link into his Zoom app, and he is unsure which permission that call requires. The relevant Zoom API is "Generate an app deeplink", and two classic OAuth scopes (named permissions granted to an app) are associated with it:

```
app:deeplink:write
app:deeplink:write:admin
```

Both appear under the category Special in `classic-scopes.md`, the scope reference in the Zoom plugin of Anthropic's knowledge-work-plugins repository. The two entries carry the same description, "Generate an app deeplink", and each lists that one API and no other. Because the API lists match, he will find the call under either name. The visible difference between the entries is the `:admin` suffix on the second scope.